**Which stream carries which MCP notification**

In Model Context Protocol (MCP) specification revision 2026-07-28, a notification tied to one request, such as `notifications/progress` or `notifications/message`, arrives on that request's own response stream. Change notifications take a separate path. The client chooses among `toolsListChanged`, `promptsListChanged`, `resourcesListChanged` and `resourceSubscriptions`, the server acknowledges, and the notifications it sends are tagged with `io.modelcontextprotocol/subscriptionId`. That separate path is the `subscriptions/listen` stream, which the same revision introduced.